**On Microsoft Foundry, can I verify ZDR myself with a test call before moving eligible customers over?**

On Foundry, the confirmation comes from your Anthropic account team. The same is true for Amazon Bedrock and Claude Models on Google Cloud (Google managed): the account team confirms that access with zero data retention (ZDR) is on.

The self-service check belongs to the other platforms, namely the Claude API, Claude Platform on AWS, and Claude Models on Google Cloud (Anthropic managed). There, you confirm each workspace's retention settings and send a test request.

Whichever platform you use, check your setup before moving eligible end customers' traffic. On any cloud platform, don't rely on ZDR or move eligible traffic there until the account team confirms that it's on.